**Why spend reports may be missing or partial on seat-based Claude Enterprise plans**

A seat-based Claude Enterprise organization sees no spend reports unless it has enabled usage credits. Even with credits enabled, the data counts only overage, so usage inside the seat allotments isn't included. Where the reports are available, they present actual spend and list price in a total spend graph, a breakdown by model, spend concentration and usage limits. The total and by-model views offer month-to-date, quarter-to-date, year-to-date and 1-year periods. These reports make up the "How much is Claude costing?" section on the Overview page of Analytics.